**`executable`, `executableArgs`, `abortController`, `betas` and `hooks`**

`executable` is the TypeScript Agent SDK `query()` option that chooses the JavaScript runtime: `'bun'`, `'deno'` or `'node'`, auto-detected by default. `executableArgs` (`string[]`, default `[]`) passes arguments to that executable. `abortController` takes an `AbortController` for cancelling operations and defaults to `new AbortController()`. `betas` (`SdkBeta[]`, default `[]`) enables beta features, and `hooks` (default `{}`) registers hook callbacks for events.

```typescript
const abortController = new AbortController();

const options = {
  executable: 'node' as const,
  abortController,
};
```